An internal status page at a music-licensing company sometimes shows no Claude bulk jobs at all, and nobody can tell whether none exist or the lookup broke. The Go handler behind it loops over the jobs and renders whatever came back, with no error handling anywhere.

The gap comes from how listing works for the Message Batches API in the Claude Go SDK. `client.Messages.Batches.ListAutoPaging` returns just an iterator, with no second error value to check at the call. A failure is detected by calling `iter.Err()` once the `for iter.Next()` loop has ended:

```go
iter := client.Messages.Batches.ListAutoPaging(ctx, anthropic.MessageBatchListParams{Limit: anthropic.Int(20)})
var ids []string
for iter.Next() {
    ids = append(ids, iter.Current().ID)
}
if err := iter.Err(); err != nil {
    return err
}
```

With that check in place, the page can show an error message for a failed lookup and an empty table only when the listing succeeded.